An on-call engineer at a travel booking company notices a deprecation label on the call her nightly job uses to retire MCP tunnel certificates, and she wonders whether tonight's run will break. The call is the Claude Admin API's beta Archive Tunnel Certificate endpoint, `POST /v1/organizations/tunnels/{tunnel_id}/certificates/{certificate_id}/archive`.

Existing integrations like hers continue to work during the migration window, using the `org:manage_tunnels` scope and this header:

```
anthropic-beta: mcp-tunnels-2026-05-19
```

That allowance lasts only for the window. Afterwards the endpoint will be removed, since `/v1/tunnels` on the Claude API supersedes it. While the window is open she can leave the job's header and scope as they are and schedule the move to `/v1/tunnels`, which uses `anthropic-beta: mcp-tunnels-2026-06-22` and a WIF token with `workspace:manage_tunnels`.